A support lead at a bicycle shop wonders whether she can manage automated assistants and her store of help articles from Claude, alongside the shop's customer records. Before planning anything, she needs to learn what is actually on offer. The AI CRM by MakeBox plugin in the Claude marketplace includes a component for exactly this question, called makebox-crm-ai-agents. It explains the availability of AI agents and of knowledge-base operations in the AI CRM by MakeBox Claude directory profile. The component is described as explaining availability, so it is the place to find out whether those two kinds of work can be done in that profile. She should take her answer from makebox-crm-ai-agents and plan the shop's work around it.